Giving an AI voice agent an action, such as a call transfer or a booking, has two sides: the action itself and its link to an agent. For the action itself there are `create_action` and `delete_action`. For the link there are `attach_action_to_agent` and `detach_action_from_agent`. All four tools are part of the Synthflow connector in the Claude marketplace, which works with Synthflow agents that make and take phone calls.